To avoid a refusal when bringing its own encryption key, an organization needs two things in place ahead of time. One is Anthropic's approval for the audit record of Anthropic employees viewing covered content, which is called Access Transparency. The other is the Compliance API, turned on. Having only one of the two is not enough, because Anthropic may decline the attachment unless both are present. The key in question is the customer-managed encryption key (CMEK).